**Continuing a Claude Code conversation from its `.jsonl` transcript**

If what you have is a Claude Code session's `.jsonl` transcript file rather than its session ID, you can still carry on the conversation recorded in it. Take the file's absolute path and put it where the ID would normally go, as the argument to `--resume`:

```bash
claude -p "Continue that review" --resume "$transcript_path"
```

In this non-interactive call, `$transcript_path` is a shell variable that you have set to that absolute path.